`api://AzureADTokenExchange` is Microsoft Entra's fixed audience for incoming Kubernetes service account tokens. In an Entra Workload Identity setup on AKS, you pass it as `--audience api://AzureADTokenExchange` when creating the federated credential on the managed identity. It has no relation to the app registration that represents the Claude API audience in your tenant, even though both are called audiences.